A grant writer hears that Anthropic's most capable generally available model handles long projects well. She opens a new task, starts typing, and assumes that model is already the one doing the work.

That assumption would be mistaken. Claude Fable 5 is not the default model in Claude Cowork, Anthropic's agentic AI system for knowledge work, and a user needs to select it. As of Anthropic's article of July 16, 2026, the default was Claude Sonnet 5. Anthropic called Claude Sonnet 5 the right choice for everyday tasks that a person would handle in quick passes, so the default may serve her for a short edit. For a complex or ambiguous proposal, she should choose Claude Fable 5 herself, keeping in mind that it spends more time thinking and uses more of her usage limits.